**After we upgraded a claude.ai project, I set a tag using the ID we've always used. The request went through, but the upgraded project doesn't have the tag. Aren't the two kept in sync?**

They aren't. An upgrade archives the classic project and creates a separate project in the new projects experience. The beta project tag endpoints still accept the classic ID, which is why your request worked, but a tag set with that ID after the upgrade stays on the classic project and never reaches the upgraded one.

New work happens in the upgraded project. To tag that work, repeat the request with the upgraded project's own ID, and update the ID stored in your script.